**Q: I've written plenty of prompts for prototypes, but doing it for a shipped product feels like a different job. Does Anthropic's "Building Products on Claude Opus 4.7" webinar get into that?**

It does, under a topic it calls "Prompting in production." The on-demand webinar approaches the subject from two sides. Anthropic supplies its own practical prompting guidance, and the two customer teams, Solve Intelligence and Blitzy, explain how they think about prompting strategy at scale. A viewer therefore hears from the company that makes Claude and from practitioners who run Claude in production. Anthropic is represented by Marius Buleandra of its Applied AI team, while Sanj Ahilan appears for Solve Intelligence and Sid Pardeshi for Blitzy.